**Hand-written and generated files in Agent Skills evals**

`evals/evals.json`, which stores a skill's test cases, is the main file that an Agent Skills author writes by hand. The other JSON files come out of the eval process itself: `grading.json` (results of the pass/fail checks called assertions), `timing.json` (tokens and duration) and `benchmark.json` (aggregated statistics). Those three can be produced by the agent, by scripts, or by the skill author.